Midway through a month-long cooking competition, the recipe-feedback assistant on the contest site starts following different instructions. A teammate had edited its prompt, and entries submitted afterward were reviewed under the new wording.

The cause is how the site starts its Claude Managed Agents sessions. An agent, the stored configuration of model, system prompt and tools, is a versioned object. Passing the string shorthand `agent: agent.id` means "use the latest version," so new sessions pick up whichever version is newest. To hold every entry to one configuration, the developer passes the pinned object form in TypeScript:

```ts
const session = await client.beta.sessions.create({
  agent: { type: "agent", id: agent.id, version: agent.version },
  environment_id: environmentId,
});
```

The version has to be the intended one, so she saves the `agent.version` value chosen at the contest's launch and supplies it for each new session.